**Three builds in progress, one to stop**

An agent on `claude-opus-5-6` has started three builds with async tools on the Claude Messages API, and the user wants the second one cancelled. The application's cancel tool takes an ID, so Claude must have been given that ID. Later, as outputs come in, seeing the same ID again in every late result can help Claude tell which build produced what. The place to supply the ID first is the `content` of the running result (`status: "running"`), together with a statement that the work hasn't finished.